**What does "customer-managed key" mean on Claude Platform? Do I hand a key over to Anthropic, and do I need my own bucket first?**

A customer-managed key is an encryption key that your organization holds in its own key management service, and your data is encrypted with it.

A bucket of your own isn't a prerequisite, because the key works in either setup. With Enterprise Frontier Safeguards (EFS, in beta), Sealed Safety Data goes to your bucket, and using your key is the recommended option, with an Anthropic-managed key as the alternative. With Anthropic-managed storage, Enterprise Data Controls lets you use your key in place of an Anthropic-managed one.